Kofi, a .NET developer on Windows, keeps `check.ps1` inside his repository and wants Claude Code to call it automatically, wherever teammates clone the project. His first attempt put the path in single quotes, and the project folder was never filled in.

In a Claude Code command hook that runs PowerShell in shell form, he can reference the project root as `${CLAUDE_PROJECT_DIR}` or as `$env:CLAUDE_PROJECT_DIR`. Path placeholders such as `${CLAUDE_PROJECT_DIR}` work inside double-quoted strings. They don't work inside single-quoted strings, because PowerShell doesn't expand variables there.

This `settings.json` hook uses the `$env:` form in double quotes, escaped for JSON:

```json
{
  "type": "command",
  "shell": "powershell",
  "command": "& \"$env:CLAUDE_PROJECT_DIR\\.claude\\hooks\\check.ps1\""
}
```

Kofi should avoid the bare spelling `$CLAUDE_PROJECT_DIR`, which PowerShell resolves to `$null`.